Specifying the output format is a prompting technique for consistent responses from Claude. The developer defines the wanted format precisely in the prompt, using JSON, XML or a custom template, so that Claude follows every formatting element the developer requires. A JSON definition might list keys and their types, while an XML definition might lay out the tags in order. For JSON that has to follow a schema, Claude Platform's structured outputs feature is preferred unless more flexibility is needed than a schema allows.